**Can a folder list stand in for a container?**

An e-sports statistics site runs a match-analysis agent on Claude Managed Agents (beta) with a self-hosted worker on its shared build server. The developer hopes to skip container setup by listing which folders the agent may touch.

A folder list does not isolate the agent. `AgentToolContext`, the execution context for tool calls in the Python, TypeScript and Go SDKs, has two path options: `allowed_roots` (TypeScript: `allowedRoots`; Go: `AllowedRoots`) and `read_only_roots` (TypeScript: `readOnlyRoots`; Go: `ReadOnlyRoots`). They are guardrails for the file tools (`read`, `write`, `edit`, `glob`, `grep`), not a sandbox. Commands run through the `bash` tool are not constrained by either one.

To separate sessions from the build server, the developer can launch a sandbox per session, with `ant beta:worker run` as its entrypoint. That command handles one claimed session and exits.